**Browser use results as Claude's basis for the next move**

Browser use results are the `tool_result` blocks that your application returns for calls from `browser_toolset_20260801` on the Claude API. They can contain page text, accessibility trees, screenshots and tab state. A supported model such as `claude-opus-5-6` reads them and takes one of two paths. If it needs more, it returns further member tool calls, which you run in order and answer as before. If it doesn't, it returns a text response to the user.